Pricing a subscription for a screenwriting feedback tool means knowing what a twenty-turn session costs. The founder runs Claude Opus 4.5 with thinking enabled and is unsure whether reasoning from turn 1 is paid for again on turn 20, and at which rate.

The Claude API bills thinking tokens as output tokens once, when Claude generates them. They are never charged at the output rate a second time. What follows depends on the model. Claude Opus 4.5 keeps previous thinking blocks by default, so those blocks become part of each later request's input and are billed as input tokens, like the rest of the conversation history.

The cost model therefore needs two lines: an output charge at generation and a recurring input charge on later turns. On a model that strips previous thinking, such as Claude Haiku 4.5, the second line does not apply by default.